**`chat_messages` in the Get chat messages response**

`chat_messages` is the array of messages that the Claude Compliance API's Get chat messages endpoint returns alongside the chat's `id`. Each entry includes its own `id` (for example `claude_chat_msg_abcd1234`), `artifacts`, `files`, `created_at` and `content`. The `content` field is an array of blocks, and each block has the type `text`, `tool_use` or `tool_result`.